**Designing one query builder for both Claude analytics endpoints. What can be shared, and what needs a special case?**

Most of it can be shared. In the beta Usage and Cost Analytics API, any filter, dimension, or time bucket that works on `GET /v1/organizations/analytics/usage` works on `GET /v1/organizations/analytics/cost` too.

Special-case two dimensions that only the cost endpoint has: `cost_type` and `token_type`. Your validator should leave them out when it enforces the cap of five dimensions in `group_by[]`, because they don't count toward it. A cost query can therefore list five ordinary dimensions, such as `model` and `actor`, and still add both. The `order_by` values also differ by endpoint, with `amount`, `list_amount`, and `time` on the cost side.